**Q: We set `SELF_HOSTED_AGENT_PROXY_ACCEPT_INLINE_SECRETS` to `false` on our Claude Code self-hosted Agent Proxy. So Anthropic no longer holds what we saved, and session values like cookies are covered too?**

Neither is true. The setting makes Anthropic and the self-hosted Agent Proxy refuse secrets and tokens that come from credentials saved in your organization's settings. Anthropic still stores what you save in those settings.

It also doesn't cover values inside your sessions' own requests. By default, checks still carry those values, for example:

* Cookies
* API keys in headers other than `Authorization`
* Tokens in query strings

To keep a credential's value on the proxy's side rather than in claude.ai, use a secret reference. The credential in claude.ai then contains only `secret:<id>`, which names an entry in the proxy's secrets file.